**Deleted/changed conflict in a `read_write` memory store**

The conflict "deleted in the store, changed in the sandbox" is the one case where the sandbox's copy prevails. In a Claude Managed Agents self-hosted sandbox (beta) with a memory store attached as `access: "read_write"`, suppose a memory was removed from the store and its local file was modified, both since the previous sync. The worker, which syncs stores from your host, creates the memory again from that file at the next sync. The deletion in the store is undone.